**So after the owner answers the agent's questions, does the description of the system actually change, or do the answers just get tacked on somewhere?**

They get folded into the system context. In the sample run of the Claude Cookbook vulnerability detection agent (April 22, 2026, Claude Agent SDK with `claude-opus-4-7`), the first draft said the deployment context of the `canary` test program was unknown from the code alone.

After the owner interview, the refined `THREAT_MODEL.md` stated that `canary` is not network-facing, that its input file is fully attacker-controlled (typically an emailed or downloaded file opened by the local user), and that it runs as the invoking user with no sandboxing. It concluded that any memory-safety bug yielding control flow means code execution in that user's security context.